**Will the agent remember where it was?**

Nadia designs a multi-step audit agent: read invoices, record a note, read more, then write a report. She fears that shrinking the history midway would make it repeat a step or skip one.

Compaction on the Claude API (`compact_20260112`, beta flag `compact-2026-01-12`) replaces older turns with a summary, and that summary can carry task state as well as facts. In the Claude Cookbook demo (March 20, 2026), it opened with a task overview, marked batch 1 as done and batch 2 as in progress, and flagged "FILES HAVE BEEN READ, NOTE NOT YET RECORDED".

The default summarization prompt asks for anything helpful, including state, next steps and learnings. If Nadia supplies her own prompt through the `instructions` parameter, it replaces the default entirely, so the full framing, progress tracking included, is up to her. Compaction gives no cross-session persistence; memory, meaning notes in persistent external storage, covers that.